After sending a schema to the Claude API, look for the JSON in the text content block of the response, whichever of cURL or the `ant` CLI made the call. Expect it to follow the schema, with rare exceptions; a stop reason can signal such a mismatch on models later than Claude 5.5. This behavior belongs to JSON outputs, the structured outputs feature requested with `output_config.format`.